**Q: If `limit` tops out at 100, how do I get every channel in a big Slack workspace from the Claude Tag API in Python?**

`limit` is only the page size. The SDK's auto-paginating iterator fetches further pages as you loop, so the total isn't capped:

```python
import anthropic

client = anthropic.Anthropic()

channels = client.beta.organization.claude_tag.slack_channels.list(
    slack_workspace_id="T01ABCD2EFG"
)

for channel in channels:
    print(f"{channel.id}: {channel.slack.channel_id}")
```

Here `slack_workspace_id` is Slack's own workspace ID, not the `slws_` ID that the API issues. Each line prints the API's channel ID, then Slack's. The `ant` CLI also pages automatically. With cURL, or with the CLI's `--format raw`, fetching each page is your job. This beta API is for Claude Enterprise organizations, and the call needs an Enterprise Admin API key with `read:claude_tag`.